Some Claude Managed Agents setups cannot stop a script from reaching an API key, a Claude API access token or the cloud credentials of a self-hosted worker. An approval event in the session might then come from the script and not from your user. The fallback has two steps: record what the user answered before you send the confirmation, then check that record before running the tool. Apply this to `ask` calls (those needing approval) in the TypeScript reference custom tool loop.